`modelcontextprotocol/experimental-ext-interceptors` is the GitHub repository that serves as the experimental extension repository for Model Context Protocol (MCP) interceptors. Interceptors are a planned MCP primitive with two types: validators, which inspect and return pass/fail decisions, and mutators, which transform context payloads. The MCP Interceptors Working Group lists the repository among its resources, at https://github.com/modelcontextprotocol/experimental-ext-interceptors.